# Style guide entry: naming MCP servers

**Scope.** This convention applies to Claude Messages API requests that use the MCP connector (beta), which connects Claude to remote Model Context Protocol servers.

**Rule 1: keep names short and plain.** Build them from ASCII letters, digits, hyphens and underscores, as in `example-mcp`. Do not copy a host and port into the name. Claude Opus 5.6 and Claude Sonnet 5.6 requests are subject to a server name check, under which the API rejects a name that is empty, too long, or includes an unsupported character. The colon in `localhost:8080` is one such character. The response is a 400 whose error code is `mcp_server_name_invalid`.

**Rule 2: read the limits from the error.** The message in that 400 response states what a name must satisfy, so log it in full.

**Rule 3: choose the name before a conversation starts.** On those two models the check extends to the `server_name` in any `mcp_tool_use` block, the record of an MCP tool call, that you send back. To rename a server in a running conversation, follow the Claude Opus 5.6 or Claude Sonnet 5.6 migration guide.

**Rule 4: use the same string in both arrays.** Tool selection lives in an MCPToolset inside `tools`, and the API requires its `mcp_server_name` to match a `name` in `mcp_servers`:

```json
{
  "mcp_servers": [
    {
      "type": "url",
      "url": "https://example-server.modelcontextprotocol.io/sse",
      "name": "example-mcp"
    }
  ],
  "tools": [
    {"type": "mcp_toolset", "mcp_server_name": "example-mcp"}
  ]
}
```

**Rule 5: pair each name with one toolset.** A defined server must be referenced exactly once. Leaving it without a toolset violates validation, and so does giving it a second one.